The Claude for Government web portal runs in a browser. Its address is the agency's own Claude for Government address with `/gateway` added to the end. After signing in there, a user can reach their account pages. The portal is not where a person works with Claude: using Claude itself happens in a Claude app, such as Claude Desktop.